# Troubleshooting: MCP data missing from `tool_use_result` (TypeScript Agent SDK)

In the TypeScript Agent SDK, a user message that carries a `tool_result` block exposes the tool's structured output in `tool_use_result`. For MCP tools, two members of that object are sometimes absent or shorter than expected.

**Symptom: `structuredContent` is missing.** When an MCP tool returns `structuredContent`, the object normally holds what the server sent in `structuredContent` and the `McpOutput` value in `content`. Check two causes:

1. The result came from a subagent. Those results don't carry `structuredContent`.
2. The object was too large. Claude Code v2.1.287 or later drops it once it serializes to more than 1,048,576 characters of JSON and sets `structuredContentOmitted: true` in its place.

The size cap has two exceptions. Tools from in-process SDK servers are exempt and deliver the whole object. A tool whose `tools/list` entry declares an MCP Apps `ui://` resource gets a limit of 8,388,608 characters on Claude Code v2.1.295 or later, and earlier versions exempt it.

**Symptom: `resourceLinks` is missing.** This array of `SDKMcpResourceLink` entries appears when the MCP result contains `resource_link` blocks, and it requires Agent SDK v0.3.257 or later. Claude Code omits it when the result has no links and on results from subagents.

**Symptom: some links aren't in the array.** Claude Code keeps at most 50 links per result and stops adding more once the array reaches 64 KiB of serialized JSON.

**Symptom: the app extracts links from text.** Claude receives each link as a line of text in the `tool_result` block. Render the returned files from `resourceLinks` instead of parsing those lines.